The Claude Console gives an agent built with Claude Managed Agents (beta) two routes into a code base. On the first route, Console shows the equivalent API request during configuration, and the developer copies that request once satisfied with it. On the second, the developer waits until the agent works as expected, copies its agent ID along with the environment ID, and references the pair when creating sessions.